Ingrid writes long, detailed prompts for Claude Code in the terminal. When she spots a mistake deep in a multi-line prompt, she prefers fixing it in her own text editor, but hunting for the right line after the editor opens slows her down.

Claude Code's external editor shortcut, Ctrl+G, opens the prompt in an outside editor. Version 2.1.286, released September 30, 2026, improved it: editors that take a line number open on the line where the cursor sits in the prompt.

So Ingrid moves her cursor to the line with the mistake, presses Ctrl+G, and lands on that line in her editor. The improvement applies only to editors that accept a line number.